**Q: Archera calls itself an AWS partner, so I assume it only handles AWS reservations. Is that right?**

No. Archera does describe itself as an AWS partner, but its platform covers three clouds: AWS, Azure and Google Cloud. In its Claude marketplace listing, Archera presents itself as a free platform to plan, buy and manage cloud commitments across all three, and it names Reserved Instances, Savings Plans and Committed Use Discounts as the commitment types it covers. The company's stated aim is to enable companies "to understand and commit to the cloud on the best terms for their business."